**Invoke the skill first, or trim its source: two ways to keep Claude Code skill hooks**

Invoking a skill ahead of every other skill from the same source, in a newly started session, is a stopgap when its frontmatter hooks get dropped and the skills belong to someone else. The lasting change, which you request from the author, is fewer hooks or shorter matchers. If the skills are yours, make that reduction yourself, in the affected skill or its siblings from that source, then open a new session. Both remedies address the per-source skill hook limit in Claude Code v2.1.304 or later.